On a ferry, the galley's inventory assistant loses its link whenever the ship moves between coverage areas. Its Python code logs a status number for every Claude API failure, but the dropouts slip past that handler entirely. The reason is that the Anthropic Python SDK reports a network failure as `anthropic.APIConnectionError`, a different exception from `anthropic.APIStatusError`. The status error is the one that carries `e.status_code` and `e.message`. The connection error needs its own clause, and the useful advice there is to check the internet connection.

```python
try:
    response = client.messages.create(...)
except anthropic.APIStatusError as e:
    print(f"API error {e.status_code}: {e.message}")
except anthropic.APIConnectionError:
    print("Network error. Check internet connection.")
```

With both clauses in place, the crew can see whether the API answered with an error or the ship simply could not reach it.